**Our health check goes green if the marketplace has a recent sync timestamp and a commit hash. Good enough?**

No, it can go green on a failure. In the Claude Enterprise Plugins API, `last_sync_ended_at` records when the latest synchronization attempt finished, and failed attempts count too. For a connected repository that has not synchronized even once, the field holds the marketplace's creation time, so a brand-new marketplace looks recent without having pulled anything.

The hash is weaker evidence than it seems as well. `last_sync_read_sha` names the commit that the last synchronization read from the repository, and the plugin versions members are served may have come from a different commit. Base the check on `sync_status`, which gives the outcome of the latest attempt, and require `success`.